**Three organizations, one correct UUID**

Setting up a customer's key for Enterprise Frontier Safeguards (EFS) on Claude Platform can involve up to three Anthropic organizations. The platform may have an internal one and another that carries its customers' traffic, and the customer may have its own. Follow the traffic, because only the organization carrying it supplies the ID. Its UUID is shown on the Claude Console organization settings page, and the `org_` prefix is left off. That bare UUID is what replaces `<ORGANIZATION_UUID>` in the key instructions sent to the customer.